**Q: When I have an LLM compare two responses in my Claude API eval, I head them "Baseline" and "Candidate" so it has context. Sometimes one is marked "Human-written". That helps it, right?**

Those headings work against you. They invite label deference, where the LLM judge (the model doing the scoring) is swayed by what a response is called when it should be assessing what the response says.

Don't tell the judge which response is the "reference", the "baseline" or the "human" one. Both of your labelling habits reveal exactly that. Present the two responses under neutral names such as A and B, and keep the record of which is which in your own harness, outside the judge's prompt.